**`ant apply .` ignores `misc/settings.yaml`, but `ant apply misc/settings.yaml` errors out. Why the difference?**

Naming a file on the command line changes how `ant apply` treats it when it can't tell the resource kind. It looks for a top-level `type` field, then a kind directory such as `agents/` or `environments/`, then a file name starting with the kind (vaults excepted). Your file matches none of these.

During a directory walk, unmatched files such as READMEs and CI configuration are skipped. For a file that you name explicitly, the format decides: unmatched YAML or JSON is an error, and unmatched Markdown is treated as an agent. Passing a README by name would therefore plan a new agent.

If the YAML describes a Claude API resource, move it into that kind's directory or add a `type`.